**Q: We run about 40 machines. How does the Claude for Manufacturing floor schematic keep that readable on one page?**

The `daily-production-report` skill chooses a density mode from the count of confirmed machines drawn and names that mode in the caption.

- **Full**, up to 24 machines: name, OEE (overall equipment effectiveness), availability and a state word such as `OK` or `DOWN`.
- **Compact**, 25 to 60 machines: name, OEE and state word. Availability stays in the OEE table below the schematic.
- **By area**, more than 60 machines: one schematic per zone.

With 40 confirmed machines drawn, you would get Compact. Only confirmed machines count toward the mode. The skill describes the cutoffs as starting values, to be tuned against real plants.